**Q: I'm a product manager, not a coder. Am I right that people like me at Thomson Reuters were already using Claude a lot before Cowork came along?**

Yes, according to Thomson Reuters CTO Joel Hron. He told Anthropic that Claude Enterprise had already enabled strong adoption beyond engineering, with product, operations and business teams using it heavily. Cowork, Anthropic's agentic product for non-technical knowledge work, adds what he called "structured workflow capability": non-developers can move further into automation and light prototyping with the documents and data they use every day. His example was a product manager who describes a workflow, attaches relevant files and generates a first-draft structure or analysis for the team to review. Hron added a caveat: "We are still in pilot mode, but the early signals are strong."